**My agent connects to a bunch of MCP servers. Do I have to pick between tool search and programmatic tool calling, or do they work together?**

You can use both. Anthropic says these two MCP client patterns compose naturally across multiple servers, and it names three results: leaner context, fewer round-trips and faster responses. They address different parts of the load. Tool search defers loading tool definitions, letting the agent search the catalog at runtime and pull in only the tools it needs. Programmatic tool calling handles tool results in a code-execution sandbox so that only the final output reaches context. One trims what goes in before a call, and the other trims what comes back. Anthropic made this point in its April 22, 2026 post on building agents with MCP (Model Context Protocol).